**Q: I've spent years typing out steps to reproduce bugs and pasting stack traces around. A colleague told me Jam's MCP is pitched as a way to stop doing that. Did she get it right?**

She did. Jam, which records the screen and collects automatic context for issues, makes that claim in its Claude Marketplace listing: "No hand-typing repro steps, no copy-paste stack traces, no screen-share drama." That names three chores that Jam's MCP is said to remove, namely writing reproduction steps by hand, copying and pasting stack traces, and sharing a screen.

The listing states the result as "Your tools get instant context, you stay in flow." Its explanation is that dropping a Jam link into VS Code, Cursor, Windsurf or Claude brings in the whole recording.